**Set `effort` explicitly**

The `effort` parameter controls how many tokens Claude spends on a response, and stating it explicitly is a best practice on Claude Platform. There are two reasons. Defaults are not uniform across models, and the suitable starting level varies with both model and workload. In the Messages API with the Python SDK, an explicit setting is one argument to `client.messages.create`:

```python
output_config={"effort": "medium"},
```